EFS, short for Enterprise Frontier Safeguards, is an Anthropic offering that places retained prompts and responses in customer-controlled storage. On Amazon Bedrock it can also be offered through a platform, which is a company that serves Claude to its own customers. Those customers are called end customers. A company in that position can become an EFS platform and then offer EFS to its end customers. The platform setup applies only to the models that EFS covers.